A new name costs one signature and no key generation, because all leaf certificates used for TLS termination share the same key. Certificates are retained only for the 256 most recently used names. This is how leaf certificates are handled by `srt-proxy`, the mode in which Anthropic's Sandbox Runtime runs its HTTP proxy on its own for a workload hosted elsewhere.